**Stock versus tuned: the two runs in "How we Claude Code"**

The Code with Claude session "How we Claude Code" builds toward a comparison of two ways of running Claude Code. Its listing on claude.com calls them "stock" and "tuned," where stock means Claude Code without the session's configuration and tuned means Claude Code with it.

| | Stock run | Tuned run |
|---|---|---|
| Task | One task | The same task |
| Setup | Without the session's configuration | Project context files, custom commands, hooks and subagents |

Producing the tuned setup is the first part of the session, and participants do that work themselves. The listing says that they will configure a real repository, following the approach that Anthropic uses internally, with the four elements shown in the table. Once the repository is configured, they run the same task stock and tuned so that they can observe the difference firsthand.

Both steps belong to the session's stated theme, which is showing how Anthropic's engineers actually use Claude Code in their day-to-day work. The listing is written in the voice of the people who work that way, and it puts the first step in these words: "You'll configure a real repo the way we do internally."